**First week using Claude via Google Cloud, and a coworker told me to "check the Claude Console." Does that apply to my setup?**

It applies if you use Claude Models on Google Cloud (Anthropic managed). That offering comes with a new Anthropic organization for your project, and its management console is the Claude Console at `platform.claude.com`. You open the Claude Console from the Google Cloud console.

Claude Models on Google Cloud (Google managed) works differently. It involves no Anthropic organization, and you manage it in the Google Cloud console.

To find out which case is yours, look at where your requests go. The host `claude.googleapis.com` means Anthropic managed, while an Agent Platform host such as `aiplatform.googleapis.com` means Google managed.